**Letter to a colleague joining the project**

Dear Tomasz,

You have used Claude Managed Agents on the Claude API, and we run the beta on Amazon Bedrock. Here is what I wish I had known in my first week.

Creating an agent takes two things from AWS. One is an IAM role, named in `execution_identity`. The other is an inference profile ID in `model`, such as `us.anthropic.claude-sonnet-5-5` in a US region. Don't look for the inference geo setting, because it isn't offered here. The prefix of the ID (`us.`, `eu.` or `global.`, for example) determines where the model runs.

Our Monday job starts from Amazon EventBridge Scheduler. Scheduled deployments are unavailable on Amazon Bedrock, and EventBridge Scheduler is the replacement for starting sessions at set times.

You will find a small module in our code that records the `usage` field of every session. It exists because session budgets are missing on this platform, which leaves the tracking to the application.

Before you propose a design, check it against the other absent features: credential vaults, Dreams, dynamic workflows, fast mode, GitHub repository resources, session outcomes and webhook notifications. Last month I sketched a design that depended on a webhook and had to discard it.

When a task calls for several agents, `coordinator` is the single multiagent type we can use. Neither `multiagent_20261001` nor advisors are available.

Most of the Claude Managed Agents guides describe the Claude API, so compare each one with the Amazon Bedrock differences before you follow it.

See you on Monday,
Hana